**Controlling the shape of Claude Code's explanations**

To get an explanation that fits its intended use, tell Claude Code who will read it, how long it should be, or what form it should take. A person who wants something visual might send `explain how the payment retry logic works as an HTML page with a diagram, then open it in my browser`. That handles one request. If you want the same format by default across all responses, the Claude Code feature to set is an output style.